Reporting a problem from within Claude Code is possible as long as a session will start. Say an install or sign-in issue persists after you've worked through the fixes, but Claude Code still opens and gives you its prompt. In that case you can send the report without leaving the session, using the `/feedback` command.